An independent-bookstore recommendation service needs to renew each shop's Claude credential, and its developer can't find an SDK call for it.

None exists, because no SDK covers `auth.claude.com`. For Linked billing on Claude Platform (Claude Platform OAuth is in beta), renewal is a `refresh_token` grant sent as a direct HTTP POST to `https://auth.claude.com/v1/oauth/token` with this JSON body:

```json
{
  "grant_type": "refresh_token",
  "refresh_token": "<the shop's refresh token>",
  "client_id": "clid_01ABcDeFgHiJkLmNoPqRsTuV",
  "client_assertion_type": "urn:ietf:params:oauth:client-assertion-type:jwt-bearer",
  "client_assertion": "<JWT>"
}
```

The `client_id` shown is an example; use your app's own. The `client_assertion` is a JWT from your identity provider for the app's **Expected audience**, set up as the app's client authentication. The response holds a new access token and a new refresh token.